The Raw Data Pipe is the self-rendered video path in the Zoom Video SDK for Windows. `GetVideoPipe()` on a user returns an `IZoomVideoSDKRawDataPipe`, and `subscribe(resolution, delegate)` registers your `IZoomVideoSDKRawDataPipeDelegate`. That delegate receives `onRawDataFrameReceived(YUVRawDataI420*)`, and you must convert YUV to RGB and render the frame yourself. The Zoom plugin's guide says the path gives full control over frames, which you can process, filter or record, and suggests it for custom effects, AI processing and recording.

```cpp
user->GetVideoPipe()->subscribe(res, delegate)
```